**Never used Claude at all. Can I still take "Introduction to Claude Tag" on Claude Academy?**

Yes. Having used Claude in a chat is helpful for the course, but it is not required. "Introduction to Claude Tag" has two actual prerequisites. Claude Tag must be installed in your team's workspace, which lets it join channels there, and you must have access to Claude Tag in one or more channels. Some organizations limit Claude Tag to certain roles, so if you tag it and get an access message back, ask your admin before you begin the course.